**Both halves of a Claude Tag `basic` login get the same 8 KB of room, don't they? I want to put a long identifier in the username.**

They don't. On a `basic` Bundle credential in the Claude Tag API (beta, Claude Enterprise only), the 8,192-byte limit belongs to `password`. The `username` field is much smaller: it takes 1 to 512 bytes, so it can't exceed 512 and can't be empty either.

Both limits are counted in bytes, not characters, so measure your identifier that way. A 600-byte `username`, a blank `username` or a `password` above 8,192 bytes all bring back `400` with no error code. If the request was adding a credential, nothing from it is stored.